**Q: We don't subscribe to Dext, but some of our clients are on Xero. I figured we could add the Dext connector to Claude anyway. Would that work?**

No, the Dext connector for Claude requires a Dext practice account. Its Claude marketplace listing states this requirement directly. The connector brings a firm's Dext practice data into Claude, and access follows the user's existing Dext permissions. Xero appears in the listing as a condition for one feature, live bank balances for clients connected to Xero. Alongside the account requirement, the listing states "GDPR and ISO compliant" and points to trust.dext.com for details.